**The first test objects just showed up in our bucket after we switched a workspace to it. Can I flip production traffic over now?**

Wait 10 more minutes first. After you put a workspace on a customer-owned bucket for Enterprise Frontier Safeguards (EFS, in beta), Anthropic's servers don't all pick up the change at once. The order is to confirm that new objects arrive, wait another 10 minutes, and only then send traffic that you need stored in your bucket.

Before that point, stick to test requests with no sensitive data. The workspace's Sealed Safety Data, which customer-owned storage is meant to keep in your own cloud account, might go to Anthropic-managed storage during that window.